An IT manager at a mid-sized logistics firm already pays for Phished and spends much of the day working in Claude. She wonders whether the two can be linked, so that she does not have to treat them as separate places to work, and she wants to know where such a link would be offered.

The link exists as a connector named Phished, which is listed in the Claude Marketplace on claude.com. Its listing sums it up in one line: "Phished's entire ZIR app at your fingertips directly in Claude." That description is the listing's own wording about the product. The page carries an "Add to Claude" button, which opens in a new tab, and below it a short explanation and a list of the tools the connector offers. The manager finds the Phished entry in the Claude Marketplace and uses that button to add it.